Grep, a tool in Claude Code, changed in version 2.1.334 to apply fewer ignore files in some sessions. As a result it can show files that those ignore files used to hide. The changelog limits the change to some sessions and does not say it happens in all of them. Claude Code is Anthropic's agentic coding tool that lives in the terminal.